**Typing effect froze halfway through a sentence in our Managed Agents app, then the whole answer popped in at once. Bug on our end?**

Probably not. Live previews in Claude Managed Agents (beta), the `event_delta` events that carry text while the model is still generating, are best effort. Under load the server may shed deltas for an event. You then have a contiguous prefix of the text, and no further deltas come for that event, which looks like a freeze.

The answer that popped in is the buffered `agent.message`, and it still arrives complete whether or not deltas were shed. Design around that: never treat accumulated preview text as final. Use it only as a scratch buffer for display, match the buffered message by `id` when it arrives, discard the preview, and render the message's content in its place.